**My MCP client talks to both new and old servers. Some older ones return their prompt list without `resultType`. Should I reject those as malformed?**

Don't reject them. In the Model Context Protocol (MCP) specification 2026-07-28, `resultType` is the string in a `prompts/list` result that names the kind of result, which lets the client decide how to parse the object. Any server implementing the 2026-07-28 version MUST send it. Earlier protocol versions have no such field, so the specification adds a backward-compatibility rule: when the result comes from a server on an earlier version and `resultType` is missing, your client MUST handle it as though the value were `"complete"`.